A marketing agency reaches Claude through an outside service provider that it already pays for. Its operations lead, Hana, downloaded Anthropic's terms and began annotating them, assuming that they set the rules for everything her copywriters do with Claude there.

Hana should be reading the provider's agreement. For anyone who accesses Claude via a third-party platform or service provider, use of Claude in those cases is governed by that third-party platform's terms of service. Anthropic's Data Processing Addendum (DPA), by comparison, is incorporated into Anthropic's Commercial Terms of Service and is accepted when a customer accepts those terms, which relates to commercial products like Claude for Work and the Claude API. For the copywriters' work done through the outside provider, the document that governs is the provider's terms of service.